**How to Tidy a Contact List with Contact Manager for GoHighLevel**

Four skills in MakeBox AI's Contact Manager for GoHighLevel plugin for Claude suit a cleanup of a GoHighLevel contact list. The order below is one workable sequence.

**Step 1: See who is there.** Start with find-contacts. It searches by name, phone, email, tag, city, source, owner, date or your own fields. It also builds segments, meaning groups of contacts that match a search, and gives a count for them.

**Step 2: Look for doubles.** The find-duplicates skill finds duplicate contacts and explains why they look like the same person. It suggests which record to keep, and it tags the others after you approve.

**Step 3: Close the gaps.** Ask who has no email or phone. The fill-empty-fields skill finds contacts with missing or broken data: no email, phone, name, city or owner. Supply the values yourself, because the skill fills in what the person gives it, and it does so after approval.

**Step 4: Apply wider changes.** Use change-many-contacts to add or remove tags, or to change fields such as owner, city or source. It works for one contact or for many. Read the old and new values that it shows first, since the changes are made after your approval.

Steps 2, 3 and 4 each contain an approval point before a tag or value is written.